After launch, the head of analytics at a subscription business wants to know whether her question-answering agent is doing well in daily use, without reading every conversation. Anthropic's data team calls its approach passive monitoring and continuously tracks two production signals for its Claude analytics agent. The first is the share of agent queries that resolve through the semantic layer, the governed default path for data questions. The second is the share of responses that use correction language, such as "that's the wrong table" or "you're missing the fraud filter". Both signals feed a dashboard that is reviewed weekly alongside the offline eval pass rate, which comes from question and answer pairs used to test the agent. The team described this setup in its June 2026 article on self-service analytics.